**Following retries of a Claude Code API request**

When Claude Code retries a model request, the identifiers on its `claude_code.llm_request` span describe only the last try: that covers `request_id`, its mirror `gen_ai.response.id`, and `client_request_id`, the client-generated `x-client-request-id`. The span's `attempt` value tells how many tries there were in total. For detail on the individual retries, the beta trace attaches one span event per retry attempt, carrying `attempt` and `client_request_id`, and names it `gen_ai.request.attempt`.